**"Style references" in QuickDesign**

"Style references", meaning random pretty photos attached to suggest a mood, are something the QuickDesign skill warns against when generating with nano-banana-2 or Seedance 2.0 R2V (reference-to-video). The skill explains that the model treats every reference as something to anchor on, not as inspiration. It assigns the two inputs separate jobs: prompt text carries the vibe, and reference images carry pixel-accurate identity.